**How often to prune history in a cached agent**

Prune earlier messages only occasionally when a Claude API agent relies on prompt caching. Each edit to past messages makes the cache invalid for everything after the change, and on a model that runs a preserved thinking check, all thinking blocks after the rewrite become invalid too. An agent that trims or rewrites its history before each call repeats that loss continually. This habit, compacting on every turn, is one of the common cache-breakers.